Someone chatting with Claude Fable 5 in one of the Claude apps, or on claude.ai, may wonder which system prompt the model is working under in that conversation. That prompt is available to read. What Anthropic publishes for this model is specifically the one used in those two places, the claude.ai site and the Claude apps. In the Claude Platform release notes, it appears as the Claude Fable 5 system prompt.